"View invitation" is what you click in the email Claude sends when someone invites you to an artifact (email invitations are in beta on Pro, Max, Ultra, Team, and Enterprise plans). The email shows the inviter's address and the access you'll have. After clicking, sign in to Claude in a web browser with the address the invitation was sent to, then click "Accept and open." To return later, open the email's link again or bookmark the artifact.